**Q: Hand-built JSON bodies over HTTP, prompt caching on, Resumable Messages, `claude-opus-5` on Claude Models on Google Cloud (Google managed). Any serialization gotchas?**

Field order is the one specific to this setup. When you combine prompt caching with Resumable Messages (beta, header `resumption-2026-10-08`) on Claude Models on Google Cloud (Google managed), write `messages` ahead of `resumption` in every request body. It also goes ahead of any other top-level field whose value changes during the turn, for example `max_tokens` or `server_timeout_minutes` if you adjust them between requests.

The Python, Go, Java, and PHP SDKs follow a different rule: there you hold `max_tokens` constant for the whole turn instead of ordering fields. On every platform, also preserve the key order inside `tools` and `output_config`, since reordering can return `resumption_request_changed`.